A founder who does her own selling keeps getting silence from cold emails. The messages describe her product well, yet they say nothing about what the recipient's company is trying to do this year. She wonders what actually indicates that a business needs what she sells.

Tome executive Sarin Devraj answered that in Anthropic's case study on Tome's AI sales assistant: "At the end of the day, what signals whether a company needs your product is their overall strategic initiatives happening at that business." The assistant uses Claude to identify an account's key strategic initiatives and to recommend product positioning based on them. According to the case study, Claude's insights allow reps to reach out with messaging relevant to the account's most pressing priorities, a benefit it ranks as more important than faster engagement.